While wiring a GitHub Actions job for a bike-rental app to Claude Platform, a developer needs two numbers that identify his repository and its owner. He doesn't know where to find them, and he was about to type them into Python as plain integers.

Those numbers go into a workload identity federation rule, the Admin API object that matches GitHub tokens to a service account. One command prints both IDs, repository first:

```
gh api repos/OWNER/REPO --jq '.id, .owner.id'
```

Claim values in the rule's `match` are strings, so both IDs must be quoted when he calls `client.beta.organization.federation.rules.create` in the Python SDK (releases from August 26, 2026 on, with an `org:admin` OAuth token):

```python
match={"audience": "https://api.anthropic.com",
       "claims": {"repository_id": "<repo-id>", "repository_owner_id": "<owner-id>",
                  "ref": "refs/heads/main", "event_name": "push"}}
```

He swaps the placeholders for the printed digits and leaves the quotation marks in place. If a script builds the dictionary, `str()` does the conversion.